Consider an agent with five sessions on self-hosted Claude Managed Agents 0.14.0, one of which you paused individually. After an upgrade, that one session is able to run again. Keeping it stopped has a cost, since the other four sessions stop along with it. If you accept that tradeoff, act while you're still on the old release and pause the agent.